Investigating logs, managing cases and creating visualizations are among the jobs that a user can take on through Claude once it is connected to an Elastic Cloud Serverless project. Exploring indices, orchestrating workflows and running ES|QL queries are advertised as well. These claims come from the Claude marketplace listing of the plugin that provides the connection, Elastic Cloud Serverless.